**Renewing a device-code session without interrupting the user**

Users of Claude Desktop can keep working past an access token's expiry if the app renews the token shortly beforehand, during use. In device-code bootstrap mode this is possible when one sign-in also serves inference, meaning `inferenceGatewayBaseUrl` and `bootstrapUrl` have the same origin. Renewal is an RFC 6749 POST to `token_endpoint` with `grant_type=refresh_token`; a `400` reply containing `{"error":"invalid_grant"}` revokes the credential and requires signing in again. It does not help at launch, where the configuration fetch prompts for sign-in if the access token has expired. The server enables renewal by returning a `refresh_token`, optionally with `refresh_token_expires_in` in seconds.